Before switching on Claude's task-running workspace for her engineering consultancy, Priyanka wants to know which outside sites it can reach. She expects to build a fresh set of outbound rules just for it.

That isn't necessary. Claude Cowork respects the organization's current network egress permissions, the settings that govern outbound network access. On her Team or Enterprise plan, the step to take before enabling Cowork is to review the network access settings in **Organization settings > Capabilities** under **Code execution**.

Priyanka should also know what those settings leave out. Network egress permissions don't apply to the web fetch tool or the web search tool. They don't apply to MCPs (Model Context Protocol connections) either, and that includes Claude in Chrome. A tight configuration under **Code execution** therefore doesn't restrict those routes, and she needs to consider them separately.